The Batch API is Claude's option for processing large volumes of requests asynchronously. It gives a 50 percent discount, and the discount covers both input tokens and output tokens. Claude Sonnet 4.6 shows the effect: its standard prices of $3 input and $15 output per million tokens become $1.50 and $7.50 when requests go through the Batch API.